The Creative Analysis agent is one of Triple Whale's Claude-powered agents. According to Anthropic's case study of the company, one customer used it to review 600 marketing assets, which reduced a five-hour process to 10 minutes. The case study says this freed the customer's team to focus on strategy rather than manual review. The result is reported for a single customer.